**Q: A friend told me the Competitor Shop Tracker for Etsy plugin is really just one tool for following shops. Is that all there is to it?**

No, following shops is one of six skills, or named tasks, that the plugin includes. Competitor Shop Tracker for Etsy, a plugin in the Claude marketplace, lists these:

- `compare-etsy-shops` compares a shop with one or more competitors.
- `compare-prices` compares the seller's price with top listings for the same kind of product.
- `find-tag-gaps` finds tags that top listings share and the seller's listing lacks.
- `follow-competitor-shops` saves, shows or stops following shops.
- `study-one-listing` looks closely at one public listing.
- `top-shops-in-category` shows a category's leading shops by sales, reviews or listings.

Your friend was describing `follow-competitor-shops`.